**Q: The Certificates list on our Claude Enterprise MCP tunnel shows two entries, neither revoked. How do I decide what to clear out before adding a new CA?**

Two unrevoked entries put the tunnel at its limit of two certificate authorities (CAs), and an expired one still counts. Go through these cases in order and act on the first that matches:

1. A replacement is partway done, and setup didn't stop at the two-certificate limit. Make no room. Continue the replacement with the old fingerprint from your records.
2. Two clusters, or two first hosts, each use one of the CAs. Remove one install.
3. Anything else. Revoke an unused certificate.